A build or a test run can take time, and an agent that stops until it finishes leaves the rest of its task stalled. Anthropic addressed this on December 9, 2026 with a feature under which waiting on one tool does not block the other work, so Claude (Opus 4.8 and newer at launch) continues in the meantime. The feature is called async tools.